A consultant onboarding a new client wants a second source of evidence that the platform setting for tracking crypto holdings matches how the client's ledger is really organized. The tres-erp-rule-suggestions skill in the TRES Finance plugin supplies one: after reading the cost basis mode, Claude cross-checks it against the chart of accounts, the list of ledger accounts. The names of the inventory accounts are the clue. Wallet-named accounts, such as "Wallet 21 - Digital Assets", confirm `by_wallet` mode, where inventory is tracked per wallet. Asset-named accounts, such as "Digital Assets - Bitcoin", confirm `by_asset` mode, where inventory is tracked per asset across the organization. If the client's mode is `by_asset` and its ledger lists "Digital Assets - Bitcoin", the two agree. A mismatch leads Claude to present the user with three options.